An office services manager supervises staff who have never written code and who groan whenever new software arrives. He fears an AI assistant will mean weeks of setup and training that nobody has time for.

IG Group's experience with Claude for Work speaks to that worry. Anthropic's case study says Claude's conversational design and human-like communication style significantly reduced the learning curve for non-technical employees at IG Group. Olga Pirog, who leads the company's Data and AI transformation team, said that for non-technical stakeholders who might struggle with typical AI interfaces, Claude's natural conversation style made adoption seamless. In her words: "There's no complex setup or extensive training needed—once we provide access, teams intuitively understand how to interact with it and start getting value immediately." This is her description of what happened at IG Group.